A Ruby team calling the Messages API and a Java team creating agents with Claude Managed Agents (beta) can rely on the same reference skill. So can developers working in PHP, Go, C#, TypeScript, Python or cURL. These eight languages are each covered for both Anthropic surfaces by the open-source Agent Skill named `claude-api`.